The transcripts and review roles, which are among the IAM roles that give Anthropic access to a customer-owned Amazon S3 bucket in Enterprise Frontier Safeguards (EFS, in beta), can permanently delete four kinds of files: Transcripts, Safety Cases, summaries, and Safety Notices. Your team's responses are outside what those roles can permanently delete. A different role, the media-erasure role, can permanently delete object versions under `media/`.